To bring the Enterprise Frontier Safeguards (EFS) beta to staff use of Claude, a company needs an internal organization, either created or linked, and later a new workspace inside it where EFS gets set up. The process begins from the other organization: the one carrying customers' traffic is selected in the Verification Portal. From there, the steps appear under **Programs**, on the card labeled **Enterprise Frontier Safeguards**.